An image that already contains a C2PA Content Credential (a signed manifest in its metadata) keeps that credential when you upload it for Claude to analyze with the code execution tool. Uploads are not modified on the way in: each is stored as-is, existing credentials included. This differs from generated output, where supported media that Claude creates in the sandbox is signed when downloaded on the Claude API. The as-is storage rule belongs to uploads through the Files API.